While reading her server's logs, a systems engineer named Wanjiru notices something odd. She tested her company's scheduling tool from Claude Desktop on her office computer, yet no requests came from her machine's address.

This is expected with a custom connector, which links Claude to a remote MCP (Model Context Protocol) server. Claude opens that connection from Anthropic's cloud infrastructure, not from the user's device. The same is true on every Claude client, including claude.ai, Claude Desktop, Cowork, and the mobile apps. Cowork and Claude Desktop do run on her computer, but remote connectors are configured and brokered through her Claude account. The traffic in Wanjiru's logs therefore originates from Anthropic's servers rather than from her computer's network interface.